**Q: Can I safely assume every Claude API response includes some text for the user? My app combines thinking with tools and sessions get long.**

No. The context window holds the conversation history plus the new output, and thinking tokens are part of that output. When a conversation with thinking and tools reaches the window limit, the cutoff can land in the middle of the thinking block. That turn then ends truncated, with no text response.

Write your handler so it copes with a turn that has thinking and nothing else. To stay away from the limit in long sessions, the primary strategy is server-side compaction, which summarizes earlier parts of the conversation. It is in beta for Claude 4.6 and later models and Claude Mythos Preview.